**Docker fixes in the nextflow-development skill**

The `nextflow-development` skill, which runs nf-core pipelines as part of Anthropic's Bio-Research plugin, lists three Docker problems that can fail its environment check, each with a fix. If Docker is not installed, it is installed from https://docs.docker.com/get-docker/. A permission-denied error is fixed with the first command below followed by logging in again. A daemon that is not running is started with the second.

```bash
# Permission denied (then re-login)
sudo usermod -aG docker $USER

# Daemon not running
sudo systemctl start docker
```